Equal weighting, the standard scenario grid and today's date are the defaults that apply when a user supplies nothing but a list of bonds. Each can be overridden with position sizes or weights, a particular scenario like "+100bp" (a 100 basis point shift), or a chosen valuation date. What cannot be skipped is the list itself, written as ISINs, CUSIPs or RICs with commas between them. These rules govern the first step of `/review-fi-portfolio`, the portfolio review command in the partner-built LSEG Financial Analytics Plugin.